`cannot find symbol` is the Java compiler error that serves as the check on member names when writing code against the Anthropic Java SDK for the Claude API. The workflow is to look names up with `jar tf <anthropic-java-core jar> | grep -i <term>` or `javap`, write the code with those names, and let this error identify any member that is wrong. That route is faster than compiling and running a separate reflection program to enumerate members. Such a program should be avoided, because the first build is slow enough to be backgrounded in many environments, which leaves the developer polling for it.